A finance business partner at a medical products company must help pick where AI would matter most, then write a funding proposal that research, clinical, regulatory, and sales leaders will all back. He is looking for reading that covers both jobs.

Anthropic's Enterprise AI Transformation Guide for Life Sciences takes them in that order. It starts by identifying high-impact use cases across four areas: R&D, clinical development, regulatory affairs, and commercial functions. It then walks through how to build business cases that win cross-functional support while meeting compliance requirements.

He can use the first part to draw up candidates from each of the four areas and the second to shape his proposal. The guide ties this material to Anthropic's three-step approach for life sciences organizations: lay the foundation, launch a pilot, and scale impact.